**Q: My plan was to list all our MCP servers on the agent in Terraform now and hook them up to tools later. Will the Anthropic provider accept that?**

No, unreferenced servers are rejected. On the `anthropic_beta_agent` resource, which manages a Claude Managed Agents agent through the Anthropic Terraform provider, the `mcp_servers` argument lists the MCP servers that the agent connects to. Every server in that list must be referenced by an `mcp_toolset` in the `tools` argument, so each server and its toolset entry belong in the configuration together. Two more rules apply to the list: it holds a maximum of 20 servers, and the names must be unique within the array.